**I can't find Play mode in my prototype since moving it from claude.ai/design to Claude. How do I test the links?**

A project moved from standalone Claude Design has no Play mode in Claude. You click links right on the page. If clicking does nothing, check whether Properties or comments are open, because links pause while either one is.

Two kinds of links don't open in a moved project. The first is links to files that aren't pages, such as an Excel file or a PDF. The second is some of the links that jump to a spot on the same page.